Teachers file repair tickets, and a school district's facilities assistant on the Claude API reads them through an ordinary tool. The developer assumes there is no attack route, because only staff in the district office chat with Claude.

The tickets are the route. Tool output can carry text from sources outside the developer's control, such as a ticket, an email, a build log or a fetched page. Someone who can influence that text might embed instructions that try to redirect Claude. This is called indirect prompt injection, and it can happen with any tool, not just async tools, whose results arrive later than their calls.

The district should treat all tool output as untrusted, keep it inside `tool_result` blocks, and have its code say where each ticket's text came from. Risky steps such as paying a contractor get enforced in application code.